**Do I need a particular Claude model to get tool arguments streamed without buffering?**

No. The feature you want is fine-grained tool streaming, and every Claude model supports it. With it, the API sends a tool's input to your client while Claude is still generating it, skipping server-side buffering and JSON validation. Model support is given simply as "All models", so `claude-opus-5-6`, `claude-sonnet-4-6` and `claude-haiku-4-5-20251001` all qualify.

What matters is how you configure the request. Add `"eager_input_streaming": true` to each user-defined tool that should stream this way, and turn on streaming for the request. Since nothing validates the fragments first, be ready for partial or invalid JSON whichever model you pick.